Two versions of a hardware store's paint-matching chat run side by side, one on Claude Haiku 4.5 and one on Claude Haiku 5.5. Both have thinking enabled and pass every response back in full. By the tenth turn, the Claude Haiku 5.5 version's history includes content the other's doesn't.

The difference lies in how the Claude API treats thinking blocks, the reasoning Claude generated in previous assistant turns. On Claude Haiku 5.5, the API keeps them by default. They count toward the context window like any other input tokens and are billed as input tokens in later requests. On Claude Haiku 4.5 and all earlier Haiku models, the API automatically strips them from the conversation history when they are passed back.

For a like-for-like comparison, the developer can use thinking block clearing, which overrides the default in either direction.